Should streaming be turned off as soon as long streamed replies start failing in self-hosted Claude Managed Agents? Not as the first move. Leave the server streaming and change the gateway so that it stops holding replies back, which means disabling buffering in the model gateway. Giving up streaming is for the case where buffering can't be disabled, and it takes up to three steps: raising read timeouts, switching to the `gateway` provider if needed, and setting `inference.gateway.streaming` to `false`.